**Text blocks and ToolUse blocks**

The text block and the ToolUse block are the two parts that a multi-block assistant message typically contains when Claude uses a tool through the Claude API. A tool is a function that the developer makes available to Claude. The text block is human-readable text explaining what Claude is doing, for example "I can help you find out the current time. Let me find that information for you". The ToolUse block holds instructions for the developer's code: which tool to call and what parameters to use.